**Q: Is there a way to build Jotform forms from inside Claude, or do I have to do it all by hand in Jotform?**

Yes, there is a plugin for that. Form Creator, listed in the Claude marketplace at claude.com/marketplace/plugins/form-creator, creates Jotform forms and graded quizzes from either a description you write or a file you supply. You connect your Jotform account, and the plugin then works with the forms that account can access. The listing has an "Add to Claude" link. Beyond building new forms, the plugin's listing says it also handles existing ones: finding them, previewing them, editing them, and reviewing the responses they have collected.